At a game studio, outbound traffic passes through a proxy that adds the Google access token to each request. The developer of a quest-dialogue generator has been feeding the SDK a dummy token just to get the client running against Claude Models on Google Cloud (Anthropic managed), the Claude API run by Anthropic behind a Google Cloud project.

The skip-authentication setting is meant for this arrangement. With it set, the client sends no `Authorization` header and the proxy attaches the token. In Python:

```python
from anthropic import AnthropicGoogleCloud

client = AnthropicGoogleCloud(skip_auth=True)
```

The equivalents are `skipAuth` in TypeScript and PHP, `SkipAuth` in Go, `.skipAuth()` in Java, `GoogleCloudClientOptions.SkipAuth` in C# and `.auth(Auth::None)` in Rust.

This setting can't be combined with the other credential options, so the dummy token provider, and any Google credentials object, has to come out of the constructor.